PocketSmith Complete Access, the connector that gives Claude full access to a user's data in the PocketSmith personal finance software, handles routine upkeep in addition to analysis. Its Claude marketplace listing names four such jobs under the heading "Keep things tidy": categorizing transactions, creating new category rules, managing files and syncing bank feeds.